**Cleaning up `<base-dir>/_sessions/` after each session**

Per-session directories under `<base-dir>/_sessions/` aren't removed by default when a session ends on a Claude Code self-hosted runner, the process that runs cloud sessions on your hosts (public beta for Team and Enterprise plans). From v2.1.268 the runner can delete them at session end regardless of the outcome. There are two caveats. A runner that is killed, or that hits its drain deadline before cleanup, leaves them behind. A failed or interrupted session also loses its on-disk debug log. The option is `--remove-session-state [bool]`, also settable through `SELF_HOSTED_RUNNER_REMOVE_SESSION_STATE`.